**`client.organization.analytics.apps.chat.projects.list` (Anthropic Python SDK)**

`client.organization.analytics.apps.chat.projects.list(**params)` is the Anthropic Python SDK method that lists chat project activity for an organization. The call sends GET /v1/organizations/analytics/apps/chat/projects, and its return type is `SyncPageCursor[AnalyticsProjectActivity]`. It takes no positional ID; `**params` stands for its keyword parameters. In the example, `client` is the SDK client object.

```python
activity = client.organization.analytics.apps.chat.projects.list(**params)
# SyncPageCursor[AnalyticsProjectActivity]
```